**Prove your domain**, the step that can appear when you submit a Sign in with Claude app (beta) for review in the Claude Console, concerns only the domain of the app's homepage. Redirect URIs, the addresses that the browser returns to after sign-in, can be on a different domain at publishing time, such as an authentication vendor's. Register all of them first, because a non-local URI added once the app is live must be on a proven domain.